**Is the Claude Compliance API rate limit per endpoint?**

*I'm sizing several collectors and have been budgeting each endpoint separately. Safe?*

No, the limit is pooled. All `/v1/compliance/*` endpoints share 600 requests per minute for each parent organization, the top-level container of a Claude Enterprise tenant. For a standalone Claude Console organization, which has no parent, the 600 requests per minute apply to each organization. Session endpoints differ in one respect. The local session endpoints, which return transcripts of sessions on users' machines, count only against the shared limit. The remote session endpoints carry a second request budget on top of it, so a collector for remote transcripts has two budgets to respect.